Development practice evolution is the name Anthropic's Code Modernization Playbook gives to replacing legacy waterfall methodologies with continuous integration and continuous deployment (CI/CD) pipelines and automated testing. According to the playbook, deployment frequency rises from monthly or quarterly releases to multiple deployments per day. It adds that the automated testing validates more than functionality, since it also covers performance, security and compliance requirements.